The Interactive Brokers (IBKR) listing in the Claude marketplace describes an integration that connects a user's Interactive Brokers account to Claude. Its tagline reads "Trade, invest, analyze, and manage global markets." Once the account is connected, the user manages the portfolio through natural language, meaning ordinary written requests to Claude.